A team lead at a mobile app agency hears that Claude Opus 5.5 is the option for zero data retention on Google Cloud's Agent Platform (formerly Vertex AI). She changes the model in Claude Code and tells her team that nothing is stored anymore.

That announcement is premature. On Agent Platform, requests to Claude Opus 5.5 can be stored as long as either of two project settings is on for that model: data sharing, or **Enable advanced AI capabilities**. Picking Opus 5.5 in Claude Code does not, on its own, produce zero data retention.

She needs both settings turned off in every location her team uses, for Opus 5.5 and any other model their sessions use, and then confirmation from her Anthropic account team. If the project has Cyber Verification Program access, she asks the account team before touching either setting.